When a user explicitly asks for Sora 2 audio quality on a cinematic single-shot video lasting 4, 8 or 12 seconds, the QuickDesign skill's UGC video pipeline departs from its Seedance 2.0 default. The gain, per the skill, is a cleaner native audio mix. The cost is a different approach to voice continuity, because the `audio_urls` audio reference cannot be used. The model chosen for this case is `sora2-i2v`.